Claude Haiku 5.5 pricing is a pair of rates per MTok (million tokens), and prompt length selects the pair.

| Prompt size | Price per MTok (input / output) |
|---|---|
| 100K tokens or fewer | $0.10 / $0.50 |
| Above 100K tokens | $0.50 / $2.50 |

The boundary itself belongs to the cheaper tier, so a prompt of exactly 100K tokens is billed at $0.10 / $0.50.